**Why can't Claude Code's WebFetch load my dev server at `http://localhost:3000`? The server is definitely up.**

The state of your server makes no difference, because WebFetch never sends the request. The tool refuses any URL whose hostname has no dot, and it does so before making a request. That rule covers `http://localhost:3000` and bare intranet names such as `http://wiki/`. The message reads:

```text
WebFetch cannot fetch localhost or other hostnames without a dot. To reach a local server, use Bash with curl instead.
```

Usually you don't need to do anything, since the message steers Claude to `curl` in the Bash tool. Versions before v2.1.268 showed a generic `Invalid URL` error for these URLs.